**When I mark a rule wrong in the code-modernization plugin's `modernize-review`, it rewrites that rule in `BUSINESS_RULES.md`, correct?**

No. In this Claude Code plugin, `modernize-review` never edits `BUSINESS_RULES.md`, the file that holds the business rules mined by agents. It asks its questions in a pop-up and stores your answers separately, in two files beside the rules, where `$system` is the name of the system you are modernizing:

```
analysis/$system/RULE_REVIEWS.json
analysis/$system/RULE_REVIEWS.md
```

The JSON file holds the verdicts, and the Markdown file is written from it. A rule you mark wrong keeps its original card in `BUSINESS_RULES.md`, and your verdict lives in the review files, which the plan and the build honor.